The night before a lab meeting, a biology graduate student has a deck that needs repairs: one slide is obsolete, another lacks a heading, and a new slide needs a microscope photo with a few lines of explanation. He uses a Mac and wants to know whether Claude can make changes slide by slide.

PowerPoint (By Anthropic), an extension for controlling Microsoft PowerPoint on macOS, has six tools for slides and their content. Two change which slides exist: `add_slide` and `delete_slide`. One retrieves what a slide holds: `get_slide_content`. Three put material on a slide: `set_slide_title`, `add_text_to_slide` and `insert_image`. His obsolete slide calls for `delete_slide`, the missing heading for `set_slide_title`, and the new slide for `add_slide`, `insert_image` and `add_text_to_slide`. The extension needs his explicit permission through macOS security prompts before it accesses PowerPoint.